Beatriz found an interesting MCP server in a stranger's repository and wants to try it on her laptop, where her testing tool already stores OAuth tokens and client secrets for several work servers. She is considering borrowing a spare machine just for the experiment.

In MCP Inspector v2, a stdio server is a process started with her own user privileges, so it can usually read whatever the Inspector can. She should connect only stdio servers she would trust with her stored secrets. To isolate one she does not trust, she can wrap its command in a container and use that as the stdio command:

```
docker run -i --rm --network none <image>
```

Here `<image>` is the container image holding the server. The step is needed only for stdio servers. HTTP and SSE servers run no local code, so they need no process isolation.